A tooling engineer made two tweaks to his team's Claude Code settings: one to silence a confirmation that appears before a permissive mode, and one to add a line of company guidance to the warning shown when installing add-ons. Desktop app users report that neither tweak shows up.

Both keys behave differently in a local session of Claude Desktop's Code tab, which replaces the terminal interface. The Code tab has its own confirmation for Bypass permissions mode, one of its permission modes, and `skipDangerousModePermissionPrompt` doesn't skip it, so users still confirm. Likewise, the warning users see when they install a plugin doesn't include the text set in `pluginTrustMessage`. He can leave both keys in place because they still apply in the terminal, but he shouldn't expect Code tab users to read his plugin message in that warning.